Expect to write worker code if your Claude Managed Agents sessions go through Google Cloud and you want tools executed on your own infrastructure. Self-hosted sandboxes are available on Claude Models on Google Cloud (Anthropic managed) in beta, covering all models, but the prebuilt workers from the `ant` CLI and the Python, TypeScript, and Go SDKs are not what you run there. You build your own process to serve the environment's queue, and it does so by calling the Environments Work endpoints.